**Do I need to list every subdomain in `allowed_domains`?**

Hi! I'm setting up a domain filter for Claude's web search tool on the Claude API. So far I have `https://example.com`, and I was about to add the docs and api subdomains one by one. Is that how it works?

**Answer:** Two fixes. First, drop the scheme: entries in `allowed_domains` and `blocked_domains` are written as `example.com`, without `http://` or `https://`.

Second, you don't have to enumerate subdomains, since `example.com` automatically covers `docs.example.com` and the rest. Coverage doesn't run the other way. An entry of `docs.example.com` applies to that subdomain alone, so as an allow entry it returns nothing from `example.com` or `api.example.com`.